An admin reading a Claude API telemetry destination (beta) might see a per-span content cap on a destination that exports only metadata and wonder whether it does anything. It is retained but dormant. The API preserves the figure so that it takes effect after the destination's export mode changes to `content`. The cap is `traces.max_content_bytes`, and the mode under which it is kept without being applied is `traces.content_mode` equal to `metadata_only`.